**When did Claude Code officially launch? I remember using version numbers that started with 0.2, and I'm trying to work out where the cutover was.**

Claude Code became generally available with version 1.0.0, released on May 22, 2025. That release also introduced the Sonnet 4 and Opus 4 models, so general availability and those two models arrived together. The 0.2 builds you remember came earlier: version 0.2.125, for example, was dated May 21, 2025, one day before 1.0.0. A follow-up release, 1.0.1, also shipped on May 22, 2025. To see which version is installed on your own machine, run:

```bash
claude --version
```